# Timeline: one subagent's path through the single-agent-loop skill

The single-agent-loop skill in Anthropic's single-agent-loop-kit repository works in numbered steps. This sequence shows where its templates and two of its checks fall.

**Step 0, audit.** Claude starts from `templates/inventory.tsv` and `templates/PLAN.md`.

**Before any merge, fold or tool conversion.** The eval must contain a task for every production chain that includes the agents being changed, and each such task has to grade the end of its chain. `scripts/chain_coverage.py` confirms that tasks exist; Claude confirms the grading by reading them. A chain with no task cannot be bypassed. A hole in the map of other likely breaks (a lost rule, a shortcut, a wrong pick, an unwanted write) is left to the person, and proceeding means noting the gap in `change.md` and saying at the check-in that the result is silent on that break.

**Step 3, fold.** The subagent becomes a skill and tools, using `templates/skill-template.md`, `templates/skill_loader.py` and `templates/tool_spec.md`.

**Step 4, keep as a tool.** A subagent that is kept gets called as a tool. This step uses `templates/tool_spec.md` again, with `templates/subagent_response.schema.json`.

**After every change.** Claude reads routes as well as scores, since a passing task may now go through an extra agent. It looks at "Paths that changed" in the `compare.py` output, passing `--exclude` for the main agent and the agent being removed, then opens the traces of the tasks left. Each moved route is reported with its cost in model calls and tokens, and with whether the unchanged system shows the same rep-to-rep behaviour. When rows do not record which agents ran and the section is absent, Claude states that routes were not checked.

**Step 5, upkeep.** The remaining template, `templates/CONTRIBUTING-skills.md`, is used here.